To try a beta feature in a food truck's ordering bot, a C# developer put `Beta` in front of every Claude type name in the file. Most lines compiled. The one that builds the request did not, because the compiler could not find the class.

Prefixes in `Anthropic.Models.Beta.Messages` are inconsistent as of Anthropic package 13.1.0. The request parameter classes stay unprefixed: `MessageCreateParams` and `MessageCountTokensParams`. Message and block types do carry the prefix, including `BetaUserMessageParam`, `BetaMessage`, `BetaToolUseBlock` and all block param types. One call therefore mixes both styles:

```csharp
using Anthropic.Models.Beta.Messages;

var betaParams = new MessageCreateParams   // no prefix
{
    Model = "claude-opus-5-6",
    MaxTokens = 16000,
    Messages = messages,
};
BetaMessage resp = await client.Beta.Messages.Create(betaParams);   // prefixed
```

The non-beta namespace defines a `MessageCreateParams` too, so the `using` line must match the client path, here `client.Beta.Messages`.